**Q: We reach Claude through a few different routes. On which of them does the per-request geography parameter exist?**

The parameter is `inference_geo`, which picks where model inference runs for a Messages API request on Claude 4.6 and later models. It is available in three places:

- the first-party Claude API
- Claude Platform on AWS
- Claude Models on Google Cloud (Anthropic managed)

It is not available through the OpenAI SDK compatibility endpoint, so any code of yours that calls Claude that way can't set it.

Watch the similar product names. On Amazon Bedrock and on Claude Models on Google Cloud (Google managed), `inference_geo` is not applicable, because the endpoint URL or inference profile determines the region. It is also not applicable on Claude in Microsoft Foundry.